**The `inputs` parameter of Create a Dream**

`inputs` is the array in a `POST /v1/dreams` request that tells a dream what to read. Dreams are beta Claude API jobs that produce a reorganized memory store from past sessions. The array must hold exactly one `memory_store` entry and exactly one `sessions` entry. The first has `type: "memory_store"` and a `memory_store_id`; the second has `type: "sessions"` and `session_ids`.

```json
"inputs": [
  {"type": "memory_store", "memory_store_id": "memstore_..."},
  {"type": "sessions", "session_ids": ["sesn_..."]}
]
```